**What a Transcript contains in Enterprise Frontier Safeguards**

Enterprise Frontier Safeguards, a beta feature of Claude Platform, uses Safety Cases to ask a customer's team to investigate a set of messages. Anthropic writes each Safety Case as a JSON file in the customer's Case bucket. The messages themselves are stored separately as Transcripts. A Transcript is a readable copy of one message, meaning the prompt and Claude's response, and the Safety Case file points to it through `object_key`.

Every Transcript is a JSON object. The `id` field is the message ID. The `request` and `response` fields hold the message in Messages API format, and `response` can be `null`. `request_time` records when Anthropic recorded the message, `source` says where the message came from, and `schema_version` gives the version of the format. Two fields identify the sender: `organization_uuid` and `workspace_uuid`.

The workspace field deserves attention. It carries the workspace's UUID, which differs from the ID beginning with `wrkspc_`, and it is `null` when the message names no workspace. To see the user identifier attached to a call, look inside `request`, which includes the `metadata` parameter that was sent, along with its `user_id`.

Readers should not treat a Transcript as an exact record. Anthropic redacts MCP server tokens and strips out thinking blocks, and a placeholder can stand in for an image or a document.

Messages from Claude Managed Agents sessions follow a special pattern. In these Transcripts, `request.metadata.user_id` holds the session's ID (`sesn_...`) rather than the customer's own user ID, `request.model` reads `claude-managed-agents`, and `response` is `null`. The `request.messages` field contains placeholder text whose wording can change, so it should not be parsed.